**Sumble plugin: which tools handle companies and their tech?**

The Sumble plugin for Claude, a company research plugin in the Claude marketplace, has four tools in this area. Three carry "organization" in their names: `FindOrganizations`, `EnrichOrganization` and `MatchOrganizations`. The fourth is `SearchTechnologies`. Note the spelling when you refer to them, since `EnrichOrganization` is singular while `FindOrganizations` and `MatchOrganizations` are plural. These tools sit alongside the listing's statement that Sumble lets you research any company from Claude and see what technologies an organization uses.